**I've built plenty of REST clients, so I'm assuming I update a Claude Managed Agents agent on Amazon Bedrock with PATCH and archive it with DELETE. Is that right?**

No, both of those operations use `POST`. In the beta Claude Managed Agents API for Amazon Bedrock, three calls work on a single agent identified by `{agent_id}`:

```
GET  /anthropic/v1/agents/{agent_id}            # Get Agent
POST /anthropic/v1/agents/{agent_id}            # Update Agent
POST /anthropic/v1/agents/{agent_id}/archive    # Archive Agent
```

Retrieving and updating share a path, so a `GET` reads the agent and a `POST` changes it. Archiving has its own path, which is the agent's path with `/archive` appended.